# How to add a scheduled Claude Security scan to a repository

The Claude Security plugin for Claude Code offers a scheduled scan in GitHub Actions. A pull request review searches only the change, while the scheduled scan covers the whole repository. It can therefore find flaws in code merged before the action was added, or flaws that a review missed.

**1. Create a second workflow file**, `.github/workflows/claude-security-scheduled.yml`:

```yaml
name: Claude Security plugin (scheduled)

on:
  schedule:
    - cron: "23 4 * * 1"
  workflow_dispatch:

permissions:
  contents: read

jobs:
  claude-security-scheduled:
    runs-on: ubuntu-24.04
    timeout-minutes: 360
    steps:
      - uses: actions/checkout@v5
        with:
          fetch-depth: 0
          persist-credentials: false

      - uses: anthropics/claude-plugins-official/plugins/claude-security
        with:
          anthropic_api_key: ${{ secrets.ANTHROPIC_API_KEY }}
          model: opus
```

**2. Pick a day and time.** The sample cron means Mondays at 04:23 UTC on the default branch. The `workflow_dispatch` trigger adds a manual run on a branch that you choose.

**3. Leave the fixed parts alone.** Keep the checkout step as it is, keep a GitHub-hosted Linux runner because no other kind works, and keep the job's name different from the pull request job's name. The only permission needed is `contents: read`.

**4. Consider the optional inputs.** These are `scan_effort` (`low`, `medium` or `high`, with `medium` as the default), `scheduled_fail_on: never` so that findings do not fail the job, and `allowed_bots: github-merge-queue[bot]`.

**5. Merge the file and start the workflow from the Actions tab.** The plugin's CI guide warns that a whole-repository scan can take hours and cost much more than a review, even when the repository is small. A scan that outruns the job's time limit leaves no report.

**6. Check the first run's time and cost.** The sample chooses Opus because Fable, the default model, costs several times as much for this scan. Lowering `scan_effort` or changing `model` cuts both time and cost.